**An image version below 3.0.0 is not a mismatch**

Seeing `v0.4.9` on `tunnel-client` or `v1.0.0` on `tunnel-gateway` can make a Claude Enterprise MCP tunnel look older than a colleague's claim that it runs "3.0.0". Both statements can be true. Those image versions shipped on December 15, 2026 in the release called 3.0.0. The number that names a release comes from neither image: it is the Helm chart version.